A senior reviewer on a payments team spends his afternoons watching machine-written code get merged, then rewritten a few days later. He wonders whether any tool vendor has measured a drop in that kind of rework.

Zencoder, a provider of AI agents for software engineering, reported such a figure. According to Anthropic's Zencoder customer case study, Zencoder achieved a 2x reduction in AI code churn with Claude. Churn here refers to AI-generated code that needs rework. The baseline matters when reading the number: the comparison was against Zencoder's previous best solution. The case study attributes the improvement to more accurate code that required less rework. Zencoder reached it using the Claude Agent SDK, in a platform that paired its own user experience and integrations with Claude's agentic core and Opus 4.1 inference capabilities.